Strict validation is the house style at a genealogy research startup: every response field is declared as required. After a declined Claude API request, the validator rejects the response because three expected fields are absent from `stop_details`, the object that describes a refusal.

Those three fields are conditional and should be declared optional. `fallback_credit_token` and `fallback_has_prefill_claim` are present with one of the fallback credit betas, so a request without such a beta shouldn't expect them. `recommended_model` is present only on requests that set `fallbacks`.

The team also planned to resend each declined request automatically to whatever `recommended_model` names. That value is a hint. The request might not be valid for the suggested model, so the retry code has to be ready for the resend to fail.